Hookify rule files are kept at `.claude/hookify.*.local.md` and should be git-ignored, which means adding them to `.gitignore` if needed. The hookify plugin gives two ways to disable a rule. One is to delete its file. The other is to set `enabled: false` in its frontmatter:

```markdown
---
name: warn-console-log
enabled: false
event: file
pattern: console\.log\(
---
```